Because the minimum cacheable prefix in Claude prompt caching belongs to the model, the choice of model decides whether unchanged caching code does anything. A 3K-token prompt is cached by Claude Opus 5, Opus 4.8 and Sonnet 4.6. Sent to Opus 4.6 or Haiku 4.5, whose minimum is 4096 tokens, it silently goes uncached. A switch can also help: Claude Opus 5 needs 512 tokens where Opus 4.8 needs 1024, so prompts that used to be too short now create entries. Check the prompt caching docs before relying on the 512 value.